A chemistry homework helper running on Claude Opus 5.6 retries declined requests on `claude-opus-5-5`. Its developer assumes that the second model continues from the thinking that Claude Opus 5.6 did earlier in the chat, since the two versions are so close.

It doesn't. Reasoning produced by Claude Opus 5.6, stored in thinking blocks, carries over to no other model. There is no exception for a refusal fallback (retrying a declined request on another model) or for a rollback to a previous model. The Messages API drops the blocks that the other model can't read and doesn't bill for them.

The helper should still send the full conversation history on every request, with those thinking blocks left in. If the chat later switches back to Claude Opus 5.6, that model reads its own blocks again.